**Looking up an organization's RBAC roles from TypeScript**

A developer who needs to see which role-based access control (RBAC) roles an organization has can read them with the Anthropic TypeScript SDK, though the SDK offers no method to create, change or delete a role. Browsing the roles means GET /v1/organizations/rbac_roles, which yields an `RBACRolesPageCursor`. Fetching a single role by ID means GET /v1/organizations/rbac_roles/{rbac_role_id}, which yields an `RBACRole`. Those two reads are the `list` and `retrieve` methods of `client.organization.rbacRoles`.

```ts
const page = await client.organization.rbacRoles.list({ ...params });
const oneRole = await client.organization.rbacRoles.retrieve(rbacRoleID);
```